Three colleagues at a ticketing startup want mockups, and each works somewhere different. Omar chats with Claude in a browser, Lena prefers starting from a menu, and Tobias spends his day in the codebase. Claude Design has an entry point for each of them.

- Omar can ask for a prototype, a mockup or a set of screens in any conversation, on the web or in the desktop app.
- Lena can open Artifacts in the sidebar, choose Design under "Make something new", and describe what she wants in the conversation that opens.
- Tobias can ask the same way in Claude Code, inside the repository. There, Claude can also read the product's code.

Whichever route they take, the design opens beside the conversation and is saved under Artifacts.